**Where does my driver code execute with the Claude browser toolset: next to the browser, or next to my API client?**

It executes next to your API client. In the Claude Python and TypeScript SDKs (browser toolset, beta), both the tool runner and `tool_result` (`toolResult` in TypeScript) run the toolset in the process of the code that calls the API.

That code holds your API key and the conversation, so it belongs outside the browser's container. The split has a consequence: the browser and the toolset no longer share a filesystem. Treat the browser as a remote browser and follow the rules for one. For example, keep `file_upload` off unless your driver checks upload paths where the browser runs.